**Why Claude's pixel positions may not match the original image**

When a box drawn from a model's answer lands in the wrong place on a large original picture, resizing is one thing to check. The numbers that Claude Sonnet 5.6 and other Claude models give are absolute pixels measured on the resized version they processed. Two fixes exist: send an image that has already been resized, or convert the returned values back to the original's scale. Even aligned values need checking, because spatial localization is approximate. This is how the coordinate-based workflows of Claude vision (points and bounding boxes) behave.